**`platformOverrides`: whole values and older versions**

`platformOverrides` holds values for particular operating systems inside a `managedMcpServers` entry in Claude Desktop on 3P. Each value under it replaces the entry's whole value on that operating system, so a list such as `args` has to be written in full. A Claude Desktop version from before `platformOverrides` uses the entry's own values on every device. Update macOS and Linux devices before moving their paths under the key. In this fragment, macOS (`darwin`) devices use only the second list:

```json
"args": ["shared-argument", "windows-argument"],
"platformOverrides": {
  "darwin": { "args": ["shared-argument", "macos-argument"] }
}
```